Unified Claude, which organizations are to adopt before the separate chat and Cowork experience is deprecated, has three advantages in Anthropic's view. The company holds that one unified Claude is simpler for teams, that it makes Claude easier for end users to use for work, and that it is easier for admins to govern. Anthropic presents these claims in describing its webinar "Unified Claude: Security and admins Q&A session".